**Decision guide: which token fields should a Claude API federation rule match for an Azure workload?**

In Workload Identity Federation, a federation rule's `match` block determines which Microsoft Entra tokens Anthropic accepts. These questions help in choosing its fields.

**`claims.oid` or `subject_prefix`?** Either works for a managed identity. A rule may match the subject with `subject_prefix` alongside the `claims` map or in place of it. An exact `claims.oid` set to the identity's full object ID and a `subject_prefix` set to the same full ID are equivalent, and the Claude Console wizard writes both.

**Why is a prefix exact here?** Entra's `sub` values for these identities are canonical GUIDs of fixed length. A prefix holding all 36 characters of the object ID can match only one subject. The guarantee comes from Entra's subject format, and `subject_prefix` does not offer it in general. Never shorten the GUID or use a wildcard.

**Are `audience` and `tid` enough?** They are not. The registered Claude API audience is open to token requests from every identity in the tenant. Leaving out an `oid` (or `azp`/`appid`) match, or supplying a wildcard or partial-GUID prefix, admits every managed identity and service principal there.

**Object ID or client ID?** The client ID claim depends on the token version: v1.0 tokens use `appid`, not `azp`, and the two never occur together. A rule on `azp` always fails against a v1.0 token. By contrast, `oid`, `sub`, and `tid` have the same values in v1.0 and v2.0 tokens. Between versions, only the issuer URL, the wizard's **Token issuer** selection, the audience, and the client ID claim name differ.